**How `count_tokens` honors `prefix_mismatch_behavior`**

`/v1/messages/count_tokens`, the Claude API endpoint for counting tokens, verifies replayed `thinking` blocks just as `/v1/messages` does on models with preserved thinking (Claude Fable 5.2, Mythos 5.2, Fable 5.1, Mythos 5.1, Opus 5.5+, Sonnet 5.5+ and Haiku 5.5). Each block's signature records the system prompt, tools and messages that preceded it. On a mismatch, `thinking.block_binding.prefix_mismatch_behavior` decides the result:

- `"error"`: the same 400 that Messages returns, with the unpublished `anthropic-thinking-prefix-mismatch` header when that header is present.
- `"drop_block"`: HTTP 200, and the count excludes the dropped block.